**FAQ for authors of Claude Code plugins that bundle MCP servers**

**Which transports can a bundled server use?**
Claude Code supports stdio, SSE, HTTP and WebSocket for plugin-provided servers. What works in practice may vary by server.

**Does the server see the user's environment variables?**
Yes. It has access to the same environment variables as a server that someone configured manually.

**How do I refer to directories in the configuration?**
Three path placeholders exist. Write `${CLAUDE_PLUGIN_ROOT}` for the plugin's installation directory, `${CLAUDE_PLUGIN_DATA}` for its persistent state directory, and `${CLAUDE_PROJECT_DIR}` for the stable project root.

**In which fields are the placeholders replaced?**
That depends on the transport. An `http`, `sse` or `ws` server gets substitution in `url`, `headers` and `headersHelper`. A `stdio` server gets it in `command`, `args` and `env`, as in this inline `plugin.json` definition:

```json
{
  "name": "my-plugin",
  "mcpServers": {
    "plugin-api": {
      "command": "${CLAUDE_PLUGIN_ROOT}/servers/api-server",
      "args": ["--port", "8080"]
    }
  }
}
```

**My stdio server failed to connect, and a new session didn't try it. Why?**
Servers of enabled plugins normally connect automatically at session startup, but Claude Code skips a stdio plugin server whose connection failed under 15 minutes before.

**Why does `/mcp` say `cached` for my server?**
At startup, a remote plugin server on HTTP or SSE that the user has used previously can show that status in place of connecting.

**Will a reload drop my server's connection?**
It won't if the server's configuration is unchanged, since Claude Code keeps that live connection. It also keeps the connection when the Agent SDK replaces the session's MCP server list without naming your server.